**Q: My CSV is mounted in the Claude API's code execution tool to save tokens. How should I word the prompt so the data itself stays out of context?**

Ask for one snippet that prints only the result, and rule out looking at the data. The Claude Cookbook guide "Cost Optimization on the Claude API" (August 9, 2026) appended this instruction to its question about a mounted claims ledger:

```text
Write a single pandas snippet that reads the mounted CSV, filters, and prints only the numeric total. Do not preview, describe, or print any rows or columns of the data itself.
```

The instruction asks Claude to read the file, filter it and print the numeric total in a single step. It goes in a text block beside the `container_upload` block that mounts the file uploaded through the Files API.